Kwame runs people operations and has already given Claude a triage role in #ask-hr. It works when colleagues tag Claude, but some forget. On Fridays he scrolls back through the week by hand, looking for posts nobody picked up and tallying what people asked about.

The second setup message for Claude Tag triage in Slack replaces that chore with a scheduled weekly rollup. Kwame pastes it in the request channel:

```text
@Claude every Friday at 3pm, post a summary of this week's requests: how many, top themes, and anything still unrouted, including posts that didn't tag you.
```

The closing words do important work. "Including posts that didn't tag you" turns the recap into a sweep, so requests that arrived without a mention are still caught. The rollup appears as a top-level post in the same channel.